**Q: What do I need lined up before I write any code against the Zoom Video SDK for Web?**

The Video SDK for Web reference in the Zoom plugin, a partner-built Claude plugin in anthropics/knowledge-work-plugins, lists three prerequisites. First come Video SDK credentials, which you get from the Zoom Marketplace at marketplace.zoom.us; you have to sign in there. Second, you need an SDK Key and Secret. Third, the app has to run in a modern browser, and the reference names Chrome, Firefox, Safari and Edge.